Someone who wants to learn how to use AI safely, effectively, and with intention, without paying for training, can turn to free material from Anthropic's education team. That material comes as courses, tutorials, and use cases, and it is gathered on one site called Claude Academy. The address of the site is academy.claude.com.